**Retrospective: our dependency-update agent opened a pull request we did not want**

*Setup.* We run a Claude Managed Agents agent that upgrades the dependencies of one GitHub repository. A scheduled deployment runs it on a cron schedule, so the agent starts its Monday session by itself. GitHub access has two parts: the repository is mounted in the session's sandbox, and pull requests go through the GitHub MCP server.

*What happened.* One Monday the agent opened a pull request for a major-version upgrade that we had planned to postpone. Nobody noticed it until Wednesday.

*How we investigated.* The session viewer in the Claude Console showed what the agent had done in that session, and the per-session usage totals showed what it had used.

*Finding 1: we had gated only some tools.* We had assumed that permission policies covered only the built-in tools. They apply equally to built-in, MCP and custom tools, and they determine whether a call is allowed, waits for our approval, or is checked by the server. Because the pull request came through an MCP tool, a policy could have held that call for us.

*Finding 2: nothing told us about the session.* Webhooks send notifications to an HTTPS endpoint when events happen in Managed Agents resources, and a change in a session's status is one such event. We had set none up.

*Actions.*
1. Make the GitHub MCP calls that open pull requests wait for approval.
2. Keep the built-in tools that the agent uses on the mounted repository allowed.
3. Add a webhook to our HTTPS endpoint, and post each session status change that it reports to the team channel.